A developer has inherited an application written well over a decade ago that people depend on daily, and he wants to know whether anyone has used AI to bring such code up to date. Mid-Ohio Food Collective is doing this with FreshTrak, its platform for pantries and food banks, whose codebase goes back more than 15 years. The team uses Claude Code to refactor it, meaning to restructure the existing code. In Anthropic's case study, Director of Software Engineering Mark Mollenkopf said: "We've been using Claude Code to help us refactor our legacy code base. That goes back fifteen-plus years, and we're now modernizing it with new levels of access, security, and an enhanced user interface." Every change still needs a human engineer's approval and passing automated tests before merging.